# The guardrails of the tax-season-organizer skill

The `tax-season-organizer` skill in Anthropic's small-business plugin produces preparation material for an accountant, covering US quarterly estimated tax and year-end 1099s. Its guardrails define what every output must say and what it must withhold.

The first concerns framing. Each deliverable is to open with the sentence "Prepared for review by your accountant — not tax advice." Saying this in chat is insufficient; the line belongs in the document header. Filing lies outside the skill's scope, and Claude is told not to file anything.

The second concerns time. Every output names its tax year. This matters because the skill's reference file, `reference/calculation-assumptions.md`, holds brackets, a wage base and due dates that are 2025 figures. When the work concerns another year, Claude is instructed to announce the mismatch loudly before presenting any number, and then either cite current figures from IRS.gov or ask the owner. The rule is stated absolutely: "Never invent a bracket, a wage base, or a due date."

A third guardrail concerns assumptions. In the quarterly document, a tax year in the header and a complete Assumptions section are both non-negotiable. That section covers the bracket rate, the business structure, state taxes being excluded, the deductible half of self-employment tax and deductions not applied. An accountant revises the estimate by changing these inputs, so leaving one unstated means rebuilding the calculation.

The last concerns personal data. A contractor's Social Security number (SSN), a full bank number or a full card number must never be reproduced, whether in the packet, the chat or a rendered page. One exception exists by design: a business's employer identification number (EIN) on a 1099.